# Worked example: documenting an LTM P/E in an earnings preview

The `earnings-preview-single` skill belongs to the partner-built S&P Global plugin in Anthropic's `financial-services` GitHub repository. It has Claude produce an HTML earnings preview for one company, ending in an appendix table whose rows carry ids such as `ref-1` and `ref-2`. This example follows one valuation multiple, the last-twelve-months price-to-earnings ratio (LTM P/E), through the skill's rules.

**The calculation.** The skill's sample formula divides the share price by the sum of four quarterly earnings-per-share (EPS) figures, Q1 through Q4. Its illustrative appendix entry reads:

```html
LTM P/E = <a href='#ref-20'>Price $172.35</a> / (<a href='#ref-8'>Q1 EPS $1.47</a> + <a href='#ref-9'>Q2 EPS $1.84</a> + <a href='#ref-10'>Q3 EPS $1.53</a> + <a href='#ref-11'>Q4 EPS $1.80</a>) = $172.35 / $6.64 = 25.9x
```

**The inputs.** All five components are anchors pointing at the appendix row for that raw data point. The skill forbids formulas written with plain-text numbers, because a reader must be able to click from a calculated value to each of its inputs. Margins, growth rates, returns and year-over-year (y/y) changes get the same treatment.

**The mention in the body.** Wherever the multiple appears in the report, it must be an `<a class="data-ref">` tag linking to its own appendix entry, in this shape:

```html
<a href="#ref-1" class="data-ref">$152.3B</a>
```

That requirement covers every factual claim, whether numeric or qualitative.

**The context.** Claude is also told to frame valuation relative to peers. In the skill's words, "A 25x P/E means nothing without knowing peers trade at 20x or 35x." The multiple therefore has to be set against what competitors trade at.